`anthropic.claude-opus-5-5` is the ID for Claude Opus 5.5 on `MantleClient`, the Amazon Bedrock client in the Anthropic PHP SDK. It shows the Bedrock rule that model IDs take an `anthropic.` prefix:

```php
$message = $client->messages->create(
    model: 'anthropic.claude-opus-5-5',
    maxTokens: 16000,
    messages: [
        ['role' => 'user', 'content' => 'Name three rivers in Europe.'],
    ],
);
```

Four models aren't on this client: Claude Opus 5.6, Claude Sonnet 5.6, Claude Fable 5.2 and Claude Mythos 5.2.